Returning from two weeks of leave, Robert Torres finds a long backlog of error reports for the inventory system he leads. Reading them one after another would take his morning, and he wants several examined at the same time.

The Sentry plugin for Claude Code includes a component for that job, an agent named `issue-summarizer`. It performs parallel analysis of multiple issues, which means it works on several Sentry issues at once. The plugin's marketplace listing names this agent among its key features, alongside automatic pattern detection across error types and root cause investigation.

For Robert's backlog, the relevant pieces are the plugin's connection to his Sentry environment, which gives Claude Code access to his error data, and the `issue-summarizer` agent, which handles the analysis of multiple issues in parallel.